**Q: One doc or two for a career plan with Claude? My to-do list and my past projects keep getting tangled.**

Two, and Claude can produce both from a single prompt. Claude Academy's career planning use case splits the work this way. The Career Action Tracker is a DOCX that looks forward and tells you what to build next. The Skills Portfolio Log is an XLSX workbook that looks backward and records what you have already done, so you can mine it for resume bullets and cover letters.

Provide your resume and target job postings, then describe both documents in the same message. Claude analyzes the resume against the roles and creates the pair, formatted for ongoing use.